**Which IDs should our logs keep in case we escalate a fallback credit issue?**

*I'm setting up logging for Claude API refusals and retries. So far we store the ID of the last call only.*

Store two. A support request about fallback credit should include the request ID of the refusal and the request ID of the retry. If your logs keep just the last call, you'll be missing the refusal, which is the response that issued the credit token. Record its ID when it arrives and save it next to the retry's ID so that you can send the pair together. Fallback credit is the beta (`fallback-credit-2026-07-01`) for retrying a refused request on another model without paying to cache the conversation twice.